**Finding a TestDino run without its ID**

Someone asking about a test run in TestDino may not have the exact run ID or counter at hand. For that case, the skill `testdino-runs` in the TestDino plugin (anthropics/claude-plugins-community on GitHub) gives Claude this instruction: "Use `list_testruns` first when the user does not already know the exact run ID or counter." Locating the relevant run is therefore the job of `list_testruns`.